**The Claude Cookbook's cost and latency optimization guides**

"Cost Optimization on the Claude API" (August 2026) and "Latency Optimization on the Claude API" (November 2026) are two eval-driven Claude Cookbook guides for agents, both listed under Agent Patterns and Evals. The cost guide applies the Claude API's cost levers one at a time in order to run agents on frontier models at production cost. The latency guide tests each of the Claude API's latency levers on a real eval to find the fastest agent configuration that still meets an accuracy bar.